**Does `traces/<id>.json` need a wrapper object, something like `{"messages": [...]}`, for the built-in hillclimb adapter?**

Leave the wrapper off. The built-in adapter reads `traces/<id>.json` directly as a `Turn[]` list, so the file is a JSON array of turns. Tool use is written as separate items in that array: one `{role: "tool_call", name, content}` entry per call and one `{role: "tool_result", content}` entry per result. With a hypothetical `lookup_order` tool:

```json
[
  { "role": "user", "content": "Where is order 881?" },
  { "role": "tool_call", "name": "lookup_order", "content": "{\n  \"order\": 881\n}" },
  { "role": "tool_result", "content": "{\n  \"state\": \"shipped\"\n}" },
  { "role": "assistant", "content": "Order 881 has shipped." }
]
```

A run with several calls repeats the pattern, with an entry for each call and each result.